# A pairing conversation about stopping agents in Claude Managed Agents

Two developers are working on a multiagent session in Claude Managed Agents (beta), where each agent has a session thread and the primary thread's agent delegates to child threads.

**Noor:** One subagent is blocked on `requires_action`, with tool calls pending. How do I cancel only that one?

**Tomas:** Name it in the event. In Python:

```python
client.beta.sessions.events.send(
    session.id,
    events=[{"type": "user.interrupt", "session_thread_id": thread.id}],
)
```

Without `session_thread_id`, all non-archived threads are interrupted, the primary among them.

**Noor:** What happens to the pending calls?

**Tomas:** Each is closed with the error result "Tool execution was interrupted before completion. Please retry." Then `session.thread_status_idle` is re-emitted with `stop_reason: end_turn`, and the model isn't sampled.

**Noor:** So the primary agent carries on?

**Tomas:** Not if it's waiting on that child, which sends no end-of-turn report after an interrupt. A `user.message` or a different thread's report has to reach it first.

**Noor:** Another child shows `budget_reached`, yet its sibling is still working.

**Tomas:** The session budget is one cap for all threads, in cents, so "500" is $5. Each thread is priced at its own served model, and they pause independently as the cap is reached. Interrupting a child idle with `budget_reached` or `end_turn` does nothing, and naming a terminated thread returns a 400 error.

**Noor:** And our dynamic workflow runs?

**Tomas:** An interrupt ends none of them. Naming a run's thread stops nothing, and you can't depend on an interrupt closing that thread's pending tool calls.